A science journalist is covering a fast-moving field and worries that any paper list from an AI assistant will be months old. She also wants to know where the results come from before she relies on them.

Claude's PubMed connector provides real-time access to the latest available data from the NCBI databases, and PubMed is updated daily with new research. All data comes from official NCBI sources:

- PubMed, the National Library of Medicine's MEDLINE database
- PubMed Central, the free full-text archive of biomedical literature
- The NCBI E-utilities API, the official programmatic access to NCBI databases

One caveat applies: the data may not reflect the most current or accurate data available from the National Library of Medicine (NLM). With that in mind, she can ask Claude to find the most recent papers on her topic and summarize new contributions to the field.